**The `amount` field of a Claude apps gateway spend limit**

`amount` sets the size of a spend cap on a Claude apps gateway. Its value is either a whole-number string of USD cents or `null`. The string `"50000"` therefore means $500, and `"10000"` means $100. Two values have special effects: `null` is unlimited, and `"0"` is a zero cap, which blocks every request.

```json
{"scope": {"type": "organization"}, "amount": "50000", "period": "monthly"}
```